Timing decides the outcome when a pipeline and a person both change the GitHub repositories that Claude can use from Slack. If a pipeline sends a write access list and someone then edits it in claude.ai, the edit stands. In the reverse order, the list that the pipeline sends replaces the edited one and drops any repository that it leaves out. This later-change-wins rule governs the repository lists of a Claude Tag Bundle under the Claude Tag API, which is in beta for Claude Enterprise organizations only.